Security advisories are the channel that the Model Context Protocol (MCP) project uses for vulnerabilities. Reports follow the MCP Security Policy. The project attaches a firm warning to this channel: a vulnerability must never be posted in a public channel. Since channels on the MCP Contributor Discord are public by default, they are not a place to disclose one.